**I've shipped plenty of React Native apps but never touched Zoom's Video SDK. What does the lifecycle look like from start to finish?**

The Zoom plugin for Claude, a partner-built plugin in Anthropic's `knowledge-work-plugins` repository, gives a typical five-step flow in its React Native Video Sessions use case:

1. The backend signs a short-lived Video SDK JWT (JSON Web Token).
2. The app initializes the SDK provider and listeners.
3. The app joins the session with a tokenized config.
4. The app drives helper APIs and event-based UI state.
5. The app leaves the session and cleans up resources.

Only the first step belongs to the backend. The remaining four run in the mobile app, which is built with `@zoom/react-native-videosdk`.